Two absences together call for a request to the Anthropic account team before migrating a Claude Enterprise MCP tunnel. If an administrator opens the tunnel in **Organization settings > Tunnels** and sees no banner and also no **Connect tokens** section, the tunnel is on the research preview and the organization doesn't have access to MCP tunnels. The administrator asks for that access, then rechecks the page to find the migration path.